For a plain-English request to reach a custom skill in Anthropic's Small Business plugin, the skill is added to the plugin's router, `smb-router`, along with a record of the phrases the owner really says to trigger it. Recurring tasks get one more thing, an offer to put them on a schedule, which turns "a skill I could run" into "something that happens without me." Registration and cadence together form step six of the plugin's `build-agent` skill.